**Thinking in the Claude API: the request side and the response side**

Thinking on Claude Platform has two halves that a developer deals with separately. One half is what the request asks for, and the other is what the response returns.

On the request side, the control is a field named `thinking`. A value placed in that field has no single universal meaning, because what it does is determined by the Claude model that receives the request. Two models given the same `thinking` value may therefore handle it differently, and the behavior has to be confirmed for the model actually in use. Configuration also covers display defaults, and a request that uses thinking is subject to limits that apply specifically with thinking.

On the response side, thinking arrives as blocks. A Claude API response can hold two kinds: thinking blocks and redacted thinking blocks. Code that reads responses should recognize both, since a parser written for only one kind is incomplete. Four topics are attached to these blocks: their summaries, their signatures, the way they stream, and the way they are sent back to the API in a later request.

The last topic matters for application structure. Because thinking blocks can return to the API as input, they belong to the data that a conversation may carry forward, and a client that discards them on arrival has nothing to send back when a later request calls for them.